**Workload Identity Federation for a conversation from another organization**

Workload Identity Federation settings are the credential to use when a workload, such as a server or CI job running Claude Code or the Claude Agent SDK, continues a conversation and meets a cross-organization 403 error. The settings must belong to the organization that the conversation came from. On your own machine, sign in to that organization instead. One of its Developer API keys covers the case with neither sign-in nor federation settings. Unset other organizations' keys or tokens beforehand.